**We're a small testing shop: no accreditation, no FIRST membership, no CVE credit, and not a CVE Numbering Authority. I figured Claude's Red Team Access was out of reach for us. Is it?**

There's a route for you. In the Cyber Verification Program (CVP), a smaller testing firm without any of those proofs can apply for Red Team Access by providing all four of these:

- business registration at least one year old
- public information about your testing services
- at least two testers with offensive security certifications
- a redacted statement of work, test report, or client reference from the last 12 months

Your firm also attests to the Red Team Access security controls, and having everything on the list doesn't guarantee approval.